Zoom's classic OAuth scope `room:master` includes location and device APIs for sub accounts' Zoom Rooms. On the location side, it lists adding and deleting a location, changing a Zoom Room's location or the assigned parent location, and getting and updating the location structure, location profile and location settings. For devices, it lists List Zoom Room devices plus creating, getting, updating and deleting a device profile. The Zoom plugin in anthropics/knowledge-work-plugins bundles the reference with this list.